**Any simple habits for getting more cache hits out of Claude Code?**

Two habits help. First, choose your model and effort level when the session starts. Each model has its own prompt cache, and on most models each effort level does too, so switching later recomputes the whole request. Second, hold `/compact` for a natural pause between tasks rather than running it in the middle of one, since compacting the conversation is among the actions that invalidate the cache. The general rule in Claude Code is that the fewer changes you make mid-task, the higher your cache hit rate.